Text sent by a `type` action lands in whatever element the previous click focused, so typing depends on that click. Dependencies like this are usual when Claude's `computer_toolset_20260801` toolset returns multiple `tool_use` blocks in one response. The application therefore follows the `content` order one block at a time and halts at the first failure, which is the execution rule for batch actions.